A manufacturing engineer wants to see exactly how a customer's new drawing differs from a housing his plant modelled earlier, and he is wary of anything changing the old file during the comparison.

In the rfq-to-quote skill of the Claude for Manufacturing plugin, this is the opening of Path B, which adapts a different part's model into an internal estimating model. Path B runs `design-space-explore/reference/adapt-prior-model.md`, the same mechanism the `design-space-explore` skill uses for its variants. The engineer opens the prior model in Fusion himself. Claude then reads it read-only: name, reference, version, parameters, bodies, sketches and unsaved changes. It compares the model with the drawing and lists each difference in one form:

```
parameter: prior value → drawing value, view and zone
```

A difference that no driving parameter controls means Path B does not fit, and the line falls back to C2, a build from the drawing.